**`vo.embed()` in the Claude Cookbooks example**

`vo.embed()` is the call that produces embeddings in the Python example of Anthropic's Claude Cookbooks embeddings guide, where `vo` is a Voyage AI client:

```python
import voyageai

vo = voyageai.Client()

texts = ["Sample text 1", "Sample text 2"]

result = vo.embed(texts, model="voyage-2", input_type="document")
print(result.embeddings[0])
print(result.embeddings[1])
```

The call embeds two sample strings with the `voyage-2` model. `result.embeddings` is a list of two embedding vectors, one for each string, and each vector contains 1024 floating-point numbers.